Scrolling back through a long session log, a computational biologist asks himself what is worth checking in all that output from a miniprotein design run. Step 4 of Route A in Anthropic's Binder Gauntlet guide (Route A is Claude Code on the user's own GPU machine) lists four questions for anyone reading the transcript:

- Did the controls go through the screen before the candidates?
- Did Claude notice disagreement between the structure predictors, and what did it do about it?
- Did the binder-gauntlet skill's checks change a selection, or did Claude only write them up at the end?
- Did Claude write the output files early?

These match the design brief, which asks for the reference panel to be screened first, for the checks to run at every selection round, and for an early complete save of the panel in case the session stops.